**Why `my-plugin:greet` shows up twice at session start**

An entry like `"my-plugin:greet"` is a skill called `greet` from a Claude Code plugin called `my-plugin`, since plugin names serve as prefixes. When a Claude Agent SDK session initializes, that entry can be found in two places in the system init message. The first is the `skills` list. The second also carries prefixed plugin commands such as `"my-plugin:custom-command"`, for example `["compact", "context", "my-plugin:custom-command", "my-plugin:greet"]`, and its name is `slash_commands`.